A product lead at a language learning company is onboarding two curriculum writers who will help write lesson prompts for Claude. They have never written instructions for a language model, and she wants reading about the general skill as well as the Claude-specific material.

For general prompt engineering craft beyond Claude-specific techniques, Anthropic points to its blog post on best practices for prompt engineering:

```
https://claude.com/blog/best-practices-for-prompt-engineering
```

The post has a different role from the Claude docs page with a similar name, "Prompting best practices." That docs page is the living reference for Claude prompting techniques and includes model-specific tuning guidance for Claude's latest models, and it is where Anthropic says to start. The lead can assign the docs page for the work on Claude lesson prompts and add the blog post for the broader craft.